While writing an internal wiki page for a photo studio's booking agent, a developer reaches the line "old conversations disappear once the notes cleanup has read them" and realizes it is only a guess.

The guess is wrong for Dreams, the research-preview feature of Claude Managed Agents on the Claude API that builds a reorganized memory store from an existing store and past sessions. Sessions are stateful resources, and their transcripts persist until the developer deletes them. If the studio no longer wants certain old booking transcripts around, deleting them is a step the developer has to take.

The wiki should also state the retention terms accurately. Dreams are not eligible for zero data retention (ZDR). There is a single exception: self-hosted Managed Agents under Legacy ZDR.